**A Converse integration that needs a different call**

The team behind a real-estate listing writer calls Claude through the Converse operation on Amazon Bedrock (bedrock-runtime). They want long neighborhood guides to continue after an early stop instead of starting over.

Resumable Messages, which lets a turn pause and resume with a token, fits the goal but not the current call. On bedrock-runtime it is offered in beta through InvokeModel only, not Converse, so these requests have to move to InvokeModel.

The feature is in beta on every platform that offers it: the Claude API, Amazon Bedrock, Amazon Bedrock (bedrock-runtime), Claude Platform on AWS, Claude Models on Google Cloud (Anthropic managed and Google managed) and Microsoft Foundry. One more exception applies on Bedrock: neither Amazon Bedrock nor Amazon Bedrock (bedrock-runtime) offers Resumable Messages in AWS GovCloud.